**Q: Experienced backend dev, hand-porting Claude for commerce. Where does most of the work land, and is auth or the checkout hand-off explained anywhere?**

The core task is implementing a backend interface over your own services. Each agent in the Claude for commerce blueprint reaches your systems through one: the shopping interface fronts catalog, cart, preferences, order, policy, and fulfillment services, and the merchant interface fronts analytics, catalog, inventory, pricing, and campaign systems. Implement the one for the agent you are building. Both of your topics appear in the repository's backend guide, which walks through four areas: identity and credentials, ordered flows, checkout hand-off, and products with options. On the shopping side, no method on the interface places an order or moves money.